**Do I run the schema migration by hand on Docker Compose?**

*I've stopped the old self-hosted Claude Managed Agents stack and can't find a separate migrate step. Also, how do I tell when the server is ready?*

Starting the new release takes care of it. The release migrates the database first and then starts your server. Build and start the new stack with one line, where `<new-directory>` is the full path of the new archive's `compose` directory:

```bash
cd "<new-directory>" && docker compose up --build -d
```

This command waits until your server is healthy. Afterward, start a session and ask the agent to run a command before you let clients send messages again.